The `encrypt` function in the SaaS OAuth guide of the partner-built Zoom plugin, in Anthropic's knowledge-work-plugins repository, is the example given for a firm rule: the guide says an app "MUST encrypt tokens at rest". The function uses the Node.js `crypto` module with the `aes-256-cbc` cipher, reads its key from `process.env.CIPHER_KEY`, and returns hex output.

```javascript
const crypto = require('crypto');

function encrypt(text) {
  const cipher = crypto.createCipher('aes-256-cbc', process.env.CIPHER_KEY);
  return cipher.update(text, 'utf8', 'hex') + cipher.final('hex');
}
```